"A reader who knows what you did not look at can calibrate everything else" is the reason the Claude Security plugin's report spec gives for listing unexamined areas. Code skipped on purpose, for example vendored, generated or documentation directories, must appear with its reason rather than silently vanish, and the spec treats such a skip as disclosure, not as failure. The paths and reasons come from `coverage.skippedComponents` and are written under the report's Coverage heading, alongside what was examined.